**Q: I assumed each chart built from the financial model in the initiating-coverage skill reads from a single tab. Does that hold for the operating metrics and scenario charts?**

It holds for one of the two. In Task 4 (Chart Generation) of the initiating-coverage skill, from the equity-research plugin in the anthropics/financial-services repository, chart_14 Scenario Comparison does read a single tab of the Task 2 financial model: the Scenarios tab, which holds the Bull, Base and Bear cases. chart_13 Operating Metrics breaks the pattern, because it draws on multiple tabs, namely the Income Statement and Cash Flow tabs. Both charts count among the eight required charts whose data comes from Task 2.